**We keep a lookup table of our Claude Enterprise custom roles, keyed by name. One name from the Admin API doesn't match what I see in claude.ai. Is that a bug, and what should I key on?**

It can be expected behavior. The Admin API exposes a custom role's name in the `display_name` field. When Anthropic provisioned the role, that value may not match the label shown in claude.ai, and Anthropic might rename the role later. A table keyed on the name could therefore stop matching.

Key your table on the role's `id`, which looks like `rbac_role_01CdEfGhIjKlMnOpQrStUv`, and read `display_name` when you need something to show a person. With the Python SDK:

```python
client = anthropic.Anthropic()

role = client.beta.organization.rbac_roles.retrieve("rbac_role_01CdEfGhIjKlMnOpQrStUv")

print(f"{role.id}: {role.display_name}")
```